**Measuring whether a model invents answers**

How frequently a model rightly admits uncertainty, whether it fabricates citations or statistics, and how its appropriate hedging compares with its confident false statements are all things that can be measured. Anthropic gathers such measurements for Claude on a regular basis, using thousands of deliberately difficult questions. Some concern niche subjects or obscure facts, and for others the honest reply is "I don't know." This testing is how Anthropic spots problems and follows its progress in reducing made-up answers, known as hallucinations.